The shared counter example in the Zoom plugin's Collaborate mode guide syncs one number across Zoom App instances using only four capabilities: `connect`, `postMessage`, `onConnect` and `onMessage`. Each increment raises the local count, re-renders, and posts a `count-update` message. Receiving instances overwrite their own count with the value that arrives.

```javascript
await zoomSdk.config({
  capabilities: ['connect', 'postMessage', 'onConnect', 'onMessage'],
  version: '0.16'
});

await zoomSdk.connect();

zoomSdk.addEventListener('onMessage', (event) => {
  const msg = JSON.parse(event.payload);
  if (msg.type === 'count-update') {
    count = msg.count;
    render();
  }
});

async function increment() {
  count++;
  render();
  await zoomSdk.postMessage({
    payload: JSON.stringify({ type: 'count-update', count })
  });
}
```